A volunteer coordinator at a literacy charity has a long to-do list and two ways of getting help from Claude: talking a task through in conversation, or handing the job off entirely. She can't tell which of her tasks belong in which category.

That choice is one of the topics in "Cowork for Nonprofits," an on-demand Anthropic webinar. Cowork is, in Anthropic's description, Claude that takes a described need and some source material and returns a finished output. The webinar covers when to hand a job to Cowork instead of chatting with Claude, and it covers the kinds of nonprofit work that Cowork is suited for. Watching the one-hour session gives the coordinator guidance on both questions, which she can then apply to the items on her own list.